**Q: Can I smoke-test my desktop driver locally before making any real API requests?**

Yes. A computer toolset driver in the Anthropic TypeScript SDK (beta) can be tried without the API by building a `BetaToolUseBlock` by hand and passing it to `toolResult()`. That block type represents a tool call from the model, so you are standing in for the model. With `desktop` as an instance of your `BetaAbstractComputerToolset20260801` subclass, this exercises the left click:

```ts
await desktop.toolResult({
  type: 'tool_use',
  id: 'toolu_1',
  toolset_name: 'computer',
  name: 'left_click',
  input: { coordinate: [640, 360] },
});
```

The `toolset_name` is `'computer'`, and `name` picks the tool. Change `name` and `input` to try the other tools you have implemented. A refusal or failure comes back as an `is_error` result.